**Q: How could a template from Anthropic's prompt generator help me test my app, beyond giving me a first draft?**

The variables make it reusable as an evaluation tool. Templates from the Anthropic Console prompt generator, announced May 20, 2024, write their variables (input fields for custom data) in handlebars notation, meaning double curly braces such as `{{CODE}}`. Different data can be inserted into the same template. Anthropic's example was content moderation: with that template, a developer could upload a content policy and a range of different chat transcripts to see how Claude behaves. Anthropic presented this process as a way to ensure that an application will respond appropriately across a variety of situations.